**Q: I know what a good result from my Claude skill looks like. Should that standard go into the skill itself, so it isn't only in my head?**

Yes. Anthropic's guide to creating Skills recommends defining success criteria and including them in the skill's instructions, the part of the SKILL.md file that tells Claude how to execute the task. The reason it gives is that Claude can then self-check against them.

The guide's example is a skill for creating financial reports. There, telling Claude what good output looks like means specifying the required sections, formatting standards, validation checks and quality thresholds, and writing those criteria into the instructions.